**Live streaming from the Zoom Video SDK for Web only needs a destination URL, doesn't it?**

A URL alone is not the full signature. The `LiveStreamClient` feature client in the Zoom Video SDK for Web starts streaming with `startLiveStream(url, key)`, which takes two parameters, a `url` and a `key`. Ending the stream is simpler, because `stopLiveStream()` takes no parameters. Those two calls are the methods listed for `LiveStreamClient` in the Zoom plugin's Video SDK web API reference, and each one returns an `ExecutedResult`.